**Brief signature errors after a key rotation**

Token exchanges that fail signature verification right after an identity provider introduces a signing key, for no longer than 1 minute, point to a known window in Claude Platform's Workload Identity Federation. It can occur in the two modes where Anthropic fetches the keys, `discovery` and `explicit_url`, and affects tokens signed with the new key. The cause is the refresh of Anthropic's cached JWKS, the issuer's public key set.